**What's the context overhead of an Agent Skill that's installed but never fires?**

Just its name and description. At startup, Claude loads the metadata from each Skill's YAML frontmatter and includes it in the system prompt as discovery information. For a PDF Skill, that block looks like this:

```yaml
---
name: pdf-processing
description: Extract text and tables from PDF files, fill forms, merge documents. Use when working with PDF files or when the user mentions PDFs, forms, or document extraction.
---
```

Until the Skill is triggered, these two fields are all of it that occupies context, at roughly 100 tokens per Skill. This lightweight approach is why you can install many Agent Skills without a context penalty.